**Q: I'm new to this. I'd love for Claude to set my out-of-office reply and make an inbox rule before my trip. Does it need some special permission?**

Yes, both tasks use the `MailboxSettings.ReadWrite` permission in the Microsoft 365 connector, and your organization must have write tools enabled. Six tools depend on that permission:

- `outlook_set_vacation` sets the automatic-reply (out-of-office) message.
- `outlook_create_filter` creates an inbox rule, and `outlook_delete_filter` deletes one.
- `outlook_create_label` creates a category in the master list, `outlook_update_label` renames or recolors a category, and `outlook_delete_label` removes one from the master list.

Editing the master list of categories differs from tagging messages. Adding or removing categories on messages uses other tools, which require `Mail.ReadWrite`.